A startup indexing podcast transcripts has two jobs: tagging huge numbers of episodes and writing a few long season recaps. Its developer assumes that a cheaper model will hold less text and wants to see the trade-off.

Within the current Claude lineup, the size limits do not vary with price. All four models have a 1M-token context window and a 128K maximum output on the synchronous Messages API. Base prices per million tokens are:

| Model | Input / output |
|---|---|
| Claude Fable 5.2 | $8 / $40 |
| Claude Opus 5.6 | $4 / $20 |
| Claude Sonnet 5.6 | $2 / $10 |
| Claude Haiku 5.5 | From $0.10 / $0.50 |

Claude Haiku 5.5 has the lowest listed rate, and its figures are starting prices. Because the context window is the same size, she can consider Claude Haiku 5.5 for the high-volume tagging and weigh a pricier model for the recaps without giving up window size in either case.